**Writable settings that became objects in Anthropic Terraform provider 0.2.0**

Anthropic Terraform provider 0.2.0 changed these writable settings from strings to objects. On `anthropic_beta_agent` and `anthropic_beta_bedrock_agent`: `model.effort`, every `permission_policy`, and `user_input` under `web_fetch.url_sources`. On `anthropic_beta_agent` alone: `inline_agents` under `multiagent`. On `anthropic_beta_claude_tag_slack_channel` and `anthropic_beta_claude_tag_slack_workspace`: `settings.guest_policy` and `settings.reply_mode`. On `anthropic_compliance_settings`: `state`. Each is now written in the form `effort = { high = {} }`, with the old value in lower case inside the braces.